**Bun as a prerequisite of the Claude Code Telegram plugin**

Bun (bun.sh) is the prerequisite listed for Anthropic's Telegram plugin for Claude Code. The plugin's MCP server, which logs into Telegram as a bot and forwards messages to the Claude Code session, runs on Bun, so Bun has to be present on the machine. The plugin's README gives this install command:

```sh
curl -fsSL https://bun.sh/install | bash
```